**Q: Once we push the Claude Enterprise configuration to Claude Desktop, we can shut down our Claude apps gateway that same day, right?**

No, pushing the configuration isn't the signal to retire it. Each user's work migrates when that user signs in to Claude Enterprise on the same computer, so the configuration change alone doesn't finish the move. Keep the Claude apps gateway running until both of these are true:

* Every user has migrated to Claude Enterprise.
* Claude Code no longer uses the gateway on any computer.

The second condition needs its own action: you stop Claude Code from using the gateway through a change to Claude Code's managed settings, which is one of the steps in migrating your fleet.